# Worked example: connecting Microsoft Entra to Claude for Government with OIDC

Dana is a tenant administrator for a Claude for Government tenant, and her agency uses Microsoft Entra as its identity provider. She is connecting single sign-on over OpenID Connect (OIDC).

**Prerequisites.** The connection needs a verified domain and a tenant administrator whose email address is at a verified domain. Dana's address is at `example.gov`, which is verified, so she qualifies. Had nobody qualified, the agency would have added such an administrator by email address and had that person sign in before connecting.

**Values going to Entra.** Dana creates an application in Entra and copies two values into it from the card on the Identity and access page:

- **Redirect URI / ACS URL**, the address where Entra returns the user after authentication. OIDC calls it the Redirect URI.
- **SP Entity ID / Audience**, the unique identifier by which Entra recognizes the application. Providers may label it Identifier, Entity ID or Audience URI.

**Values coming from Entra.** On the **OIDC** tab she enters the **Client ID**, which is the application ID that Entra assigned at registration, and the **Client secret** that Entra generated. Claude for Government stores the secret securely and never displays it again once she saves.

She opens Entra's discovery document, whose address ends in `/.well-known/openid-configuration`, and copies **Authorization URL**, **Token URL**, **Issuer** and **JWKS URL** exactly. For Entra, the Issuer ends in `/v2.0`.

**Saving.** The configuration applies at once to everyone, Dana included, so she selects **Test sign-in** to check it with her own account while remaining signed in.